An administrator at a publishing house tracks what her team has uploaded for Claude in a hand-kept spreadsheet, and it is always out of date. The uploads are custom skills, the team's own instruction packages, and the Skills API can report them directly. In the Claude Cookbook custom Skills tutorial (published October 15, 2025), the Anthropic Python SDK call `client.skills.list(source="custom")` lists the custom skills in a workspace. The entries are found in the response's `.data`:

```python
skills_response = client.skills.list(source="custom")
for skill in skills_response.data:
    print(
        skill.id,
        skill.display_name,
        skill.latest_version_id,
        skill.created_at,
        skill.updated_at,
    )
```

Each entry gives her the ID, the readable name, the latest version's ID, and the creation and update times. On SDK 2.x the call needs no beta header, as the Skills API is generally available there.